Elena wants to become a prosecutor in Los Angeles. She earned good grades in her courses on crimes and on courtroom proof, yet she keeps missing practice questions and suspects she learned a different version of the rules.

The `bar-prep-questions` skill in the Law Student plugin of Anthropic's claude-for-legal repository lists both subjects as common areas where tested rules diverge. Criminal law splits three ways, among common law, the Model Penal Code (MPC) and state codes. The skill's examples are the California Penal Code on murder degrees, felony murder scope and consent defenses. In evidence, the split is between the Federal Rules of Evidence (FRE) and state rules, and the skill says the California Evidence Code diverges materially on hearsay exceptions, character, propensity in sex-offense cases and privileges.

Where the two rules give different answers, the skill tells Claude to say so explicitly in its explanation.